# How to confirm that a Claude Code setting applied

After you edit a Claude Code settings file, four checks tell you whether the new value is the one in use.

**1. See which sources loaded.** Inside Claude Code, run `/status` and open the **Status** tab. The `Setting sources` line names each active source, for example `User settings` or `Project local settings`. Empty files are left off the line. JSON passed at launch with the `--settings` flag is labeled `Command line arguments`. If your organization's managed settings are in effect, their entry carries a parenthetical that says how they reached your machine.

**2. Look for rejected entries.** From your terminal, run:

```bash
claude doctor
```

It lists the settings entries that Claude Code refused.

**3. Check for a higher level that sets the same key.** Claude Code takes a key's value from the highest level that defines it. From top to bottom:

1. Managed settings
2. Command line (`--settings <file-or-json>`, for that session only)
3. Project local, `.claude/settings.local.json`
4. Shared project, `.claude/settings.json`
5. User, `~/.claude/settings.json`

A value in your user file therefore loses to the same key in the project's shared file. List keys such as `permissions.allow` are combined across files instead, apart from four model-related keys that have their own rules.

**4. Check your shell.** Environment variables have no place in that ranking. Where a behavior has both a variable and a settings key, the winner is decided for that pair alone. An exported `ANTHROPIC_MODEL` takes effect over the `model` key from any file, whereas `ANTHROPIC_DEFAULT_MODEL` counts only if no file sets `model`.